An operations engineer at a chip-design assistant vendor screens new customers with a checklist that Anthropic signed off on in writing. She wonders whether she must still look up every customer in Anthropic's own list before enabling them.

For Enterprise Frontier Safeguards (EFS) on Claude Platform, eligibility criteria that Anthropic approved in writing come first. The order is as follows:

1. Apply the approved criteria to the customer.
2. Record the criteria, the date, and the result.
3. If the customer meets the criteria and has a direct agreement with the platform, mark them as eligible. Anthropic's eligibility list isn't needed in this case.
4. If the customer doesn't meet the criteria, also check the eligibility list.

Both conditions in step 3 matter. Passing the checklist allows a mark without the list only when the direct agreement exists too.